Kwame handles communications for an adaptive sports club and wants Claude's drafts to sound like the club. He has pulled four donor thank-you letters and wonders whether that is enough.

The count is fine, but the mix is narrow. The `/org-voice-guide` skill in Claude for Nonprofits, used in Claude Cowork, builds a written guide to an organization's voice from three to five examples of its materials, such as newsletters, website pages, grant applications or donor letters. It also needs the club's voice or style guide, if one exists. The examples should cover each audience the club writes to, such as donors, funders and the people it serves, because that is how Claude learns the voice for each one. Kwame could swap in a grant application and a page written for athletes. He can attach the files, or Claude can find them in connected tools.